**Q: Can I skip hand-writing IAM for Enterprise Frontier Safeguards? Hoping a ready-made policy exists for Claude Platform on AWS.**

One does. The IAM principal you sign in with must be permitted to set up storage, and the `AnthropicFullAccess` policy includes that permission.

Writing your own policy is also possible. In that case, allow the `aws-external-anthropic` actions that Enterprise Frontier Safeguards (beta) setup needs, such as `RegisterAccountExternalStorage` for connecting a storage destination and `ActivateAccountExternalStorage` for running **Test setup**, and set them on `Resource: "*"`. Include them even if the "IAM actions for Claude Platform on AWS" page doesn't list them. Attaching your own encryption key additionally takes the KMS permissions for that key.